An engineer on a community forum moderation tool writes a dashboard that labels every audit entry from Anthropic as "a person looked at this." He assumes that machines never cause an entry.

There is one exception. Access Transparency reports human views of covered content as `anthropic_access` events on the Compliance API Activity Feed. It also writes a `cmek_preserve` event when Anthropic preserves content beyond the standard retention window. That record is the only event automated processing can initiate: it is written whether a human reviewer or an automated safety pipeline started the preservation. His dashboard should label it "content preserved" and fetch it by type:

```bash
curl --fail-with-body -sS -G \
  "https://api.anthropic.com/v1/compliance/activities" \
  --data-urlencode "activity_types[]=cmek_preserve" \
  --data-urlencode "limit=50" \
  -H "x-api-key: $ANTHROPIC_COMPLIANCE_ACCESS_KEY" \
  -H "anthropic-version: 2026-10-21"
```